Stable per-user token numbers for a Claude Enterprise organization depend on not querying past the export that backs the response, since anything later is incomplete. Keep the request's `ending_at` at or before that export's time, which the response gives as an RFC 3339 timestamp in `data_refreshed_at`. When none of the requested range has been exported yet, this timestamp comes back null alongside an empty `data` array. The field belongs to the legacy `GET /v1/organizations/analytics/user_usage_report` endpoint, called with a `read:analytics` key.